`claude-fable-5-2` can take over a Messages API conversation that began on Claude Opus 4.8 without losing the reasoning from those turns, because Claude Fable 5.2 reads the thinking blocks that Claude Opus 4.8 wrote. Once a tool-use loop is running on Claude Fable 5.2, each `thinking` block goes back unchanged alongside the tool results. Empty blocks are included. In Python, appending the whole content list keeps them all:

```python
messages.append({"role": "assistant", "content": response.content})
```